**Q:** What happens in Claude Desktop on Windows if our application control policy blocks the per-user ssh.exe we named in `sshClientPath`? Does the SSH remote session just fail?

**A:** Not necessarily. If application control blocks the per-user OpenSSH client, Claude Desktop's built-in SSH client tries the connection instead, and `ssh.log` in the logs directory says that the program gave no answer. The result changes if the `ssh-keygen.exe` beside the client is blocked as well: then the connection fails. To have the client you chose make the connection, allow both the client and the `ssh-keygen.exe` next to it in your application control policy. This applies to an OpenSSH client under the user's `AppData\Local` folder, which Claude Desktop supports in version 4.4212.0 or later.